**What gets delegated during hill-climbing**

Most of a `/claude-api hillclimb` round on a Claude-powered app stays in the main session. Applying the change to the codebase is quick, and so is recording it in `vN/change.*` under the round's directory, so the session does both directly. The long eval run is a background `Bash` command and is not wrapped in an `Agent`. That leaves exactly one subagent in the whole loop: the analyzer.